An organization may deliver its MCP allow and deny lists through more than one managed source. In that case, the key that tells the Claude desktop app where to check those lists has to accompany them: one identical value in each source that holds the lists, leaving out a Claude apps gateway policy, and no copy anywhere else. This rule applies to `desktopMcpServersListScope`, which requires Claude Desktop v6.28899.2 or later.